**Recipe: logging tool search outcomes in Python**

An HTTP status check won't tell you whether a Claude API tool search worked. When the built-in tool search tool fails while running, the response is still a 200. The failure sits in the body, inside a `tool_search_tool_result` block whose `content` has the type `tool_search_tool_result_error` and carries `error_code` and `error_message`. This function reads the parsed JSON content of a response from a supported model such as `claude-haiku-5-5`:

```python
def log_searches(content):
    for block in content:
        if block["type"] != "tool_search_tool_result":
            continue
        result = block["content"]
        if result["type"] == "tool_search_tool_result_error":
            print("failed:", result["error_code"], result["error_message"])
        elif not result["tool_references"]:
            print("ran, no matches")
        else:
            print("found:", [r["tool_name"] for r in result["tool_references"]])
```

The first branch can print three codes:

| `error_code` | Meaning |
|---|---|
| `invalid_tool_input` | Bad search input, such as a malformed regex or a pattern over 200 characters |
| `unavailable` | The search couldn't run, for example after a timeout or with the service unavailable |
| `too_many_requests` | Rate limit exceeded for tool search operations |

A fourth value, `execution_time_exceeded`, is defined by the API, but tool search never returns it. Count timeouts under `unavailable`.

The second branch is a successful search. No matches produce an ordinary `tool_search_tool_search_result` with an empty `tool_references` array, so keep it out of your error counts.

If the regex variant (`tool_search_tool_regex_20251119`) comes back empty when you expected a hit, the pattern missed all four searched fields: tool name, description, argument names and argument descriptions. Take the `pattern` from the `server_tool_use` block's `input` and replay it against each field:

```python
import re; re.search(r"your_pattern", "tool_name", re.IGNORECASE)
```

Capitalization can be ruled out, since matching ignores case.